`Authentication failed` is the fixed message that Claude Platform's Workload Identity Federation returns whenever it denies an assertion, the identity provider's JWT sent to `POST /v1/oauth/token`. It arrives with status 401 and the type `authentication_error`, and it reads the same no matter which check rejected the token. The opacity is deliberate: errors that differed by cause would let a caller probe how a federation rule is configured.